**Q: Inside a Python `PreToolUse` hook in the Claude Agent SDK, where do I find which file the tool is about to touch?**

Look in the callback's first parameter, `input_data`. The tool's arguments are under `input_data["tool_input"]`, so `input_data["tool_input"].get("file_path", "")` gives you the path, or an empty string when there is no `file_path` argument. The name of the event is under `input_data["hook_event_name"]`:

```python
async def show_target(input_data, tool_use_id, context):
    file_path = input_data["tool_input"].get("file_path", "")
    event_name = input_data["hook_event_name"]
    print(event_name, file_path)
    return {}
```

`PreToolUse` runs before the tool call, so you see the path before the tool executes. The event name is useful when you deny a call, because it supplies the `hookEventName` value in the returned `hookSpecificOutput` object.